Suppose Code sessions should keep Web Search while the Claude tab goes without it. Claude Desktop on third-party (3P), from version 19.9903.0, supports that split when the tool's `disabledBuiltinTools` entry is an object and not a plain name:

```json
[{ "tool": "WebSearch", "surfaces": ["claude"] }, "mcp__none__none"]
```

The `surfaces` array says where the removal applies. Use `"claude"` for the Claude tab or `"code"` for Code sessions. The second entry names no real tool; it keeps one plain name in the list so that older app versions don't disable all built-in tools.